**Q: Our new hire doesn't start for another month, but I like to get things ready early. If I send her Claude Console invite today, it'll just sit there until she needs it, won't it?**

It won't last that long. Invitations to a Claude Console organization expire: a newly invited member has three weeks to accept the invitation via email. If she waits a month to accept, the three-week window will already have closed.

Either have her accept within three weeks, or send the invite closer to her start date. An organization Admin sends it from the Members page at platform.claude.com/settings/members with the "+ Invite" button, after which she receives the emailed invite and appears on the Members list with a "Pending" badge.